During a blog migration, a developer has the lead agent paste whole converted articles into its messages to a link-checking helper, assuming the helper can't see the files. Meanwhile the helper knows nothing of a URL rule that the user explained to the lead earlier.

His assumptions about Claude Managed Agents (beta) are reversed. All agents in a multiagent session share one sandbox, one filesystem, and the same vault credentials, so the link checker can open the converted articles by path. What stays separate is the conversation. Each agent runs in its own session thread, a context-isolated event stream with a history of its own.

The fix has two parts. The lead writes articles to disk and passes along their locations, and it states the URL rule in the task it delegates, because the helper's thread doesn't contain the lead's earlier exchange with the user.